A principal investigator in neuroscience has three recurring irritations. He explains his project from scratch whenever he opens a new AI conversation, he falls behind on new papers, and he cannot tell whether each newly announced model matters for his lab.

AI Fluency for Scientists (beta) on Claude Academy has learners build one thing for each of these problems. The first is a workspace where Claude already knows their research, so they stop explaining it. The second is an agent that finds the new papers in their field and reports to them every week. The third is a five-task benchmark, a repeatable test drawn from the tasks they care about, that shows whether a new model is better at their work. He builds them over 40 lessons, about 3 hours in all.